An operations manager at an outsourced accounting firm runs wallet exports for several client organizations. She wants to know where each file lands and how to tell one client's export from another's.

The `tres-export-3rd-party-contacts` skill, part of the TRES Finance plugin for Claude Code, tells Claude to save the XLSX workbook of unidentified addresses to the outputs directory and to give it a descriptive filename like this:

```
tres_3rd_party_contacts_<org_name>_<date>.xlsx
```

The pattern carries both the organization name and the date. Claude notes the organization name at the start of the workflow, when it calls `get_viewer` to confirm that the session is active. Spaces and special characters are replaced with underscores, so an organization name made of two words appears in the filename joined by an underscore.